A film festival runs a schedule chatbot on the Claude API for ten days each year. The developer's cleanup plan has been a calendar reminder to delete the key afterwards, and last year nobody acted on it.

Key expiration, released on July 8, 2026, removes the need for that reminder. When creating a key, the developer could choose a preset, a custom duration, or **Never**. The option applied to both kinds of key in the Claude Console: API keys at platform.claude.com/settings/keys and Admin API keys at platform.claude.com/settings/admin-keys.

Existing keys were unaffected and the expiration is set at creation, so the festival makes a new key with a custom duration that covers the event. Anthropic emails the creator before expiration for keys with a lifetime of at least 7 days. A ten-day key meets that threshold, while a three-day key for a rehearsal falls below it.